Reasoning about product data together with code, documents and decisions is a benefit claimed on claude.com for one analytics integration. The claim reads: "With Mixpanel as persistent context, Claude can reason about your product data alongside your code, documents, and decisions, across any conversation." It comes from the marketplace listing for the Mixpanel connector.